# Troubleshooting session and grant conflicts in srt on Windows

Anthropic Sandbox Runtime (srt) on Windows (alpha) never changes its profile grant, the read access that sandboxed commands have to listed profile directories, while a sandbox session or command of the user is running. `srt-win` tracks what is running, and these errors follow from that.

## `profile_grant_blocked_by_session` or `kept_grants_in_use`
A grant (`grantWindowsProfileRead()` or `srt-win profile grant`), `srt-win profile forget` or an uninstall was attempted while something was running. Nothing was written. Read the processes named in the refusal, close the running sessions and try again.

No session is exempt from being counted, because `initialize()` registers each one with `srt-win`. Even a command wrapped without a session registers itself for as long as it runs, taking `srt-win`'s lock one more time to do so.

## `profile_operation_in_progress`
This is the conflict in the other direction: a session or command tried to start during a grant or a forget. Those operations last from half a minute to many minutes on a large profile, and srt fails the start instead of holding it until the end. Expect the error at once where the grant's status is requested, and after about three seconds where the start waits for the lock.

## Exit code 26, `session_ended`
The process that started the command ended while the command was running, for instance because it was killed or crashed. `srt-win exec` watches that process, terminates the command and everything it started at once, and exits **26**, which `parseWindowsSandboxError` reports as `session_ended`. As a result, "no session is running" also means that no sandboxed process is.